Mei, a release engineer, has Claude checking a slow deployment over and over. She notices that the gaps between checks vary, and she wants to know what sets them and how the repetition ends.

In a self-paced `/loop` in Claude Code, Claude picks the timing with the `ScheduleWakeup` tool. At the end of each iteration, Claude calls it to choose when the next one runs, between one minute and one hour out. To end the loop instead, Claude calls the same tool with this input, which cancels the pending wakeup:

```
stop: true
```

Mei can also see the schedule from a hook: the pending wakeup appears in `session_crons` in the input that a Stop hook receives.